Two blocks mention the dispatch channel in an elevator-maintenance firm's Terraform code: one for the channel itself and one that attaches something to it. The developer releasing the channel from Terraform has protected the first block and is about to delete the second as leftover clutter.

That second block is an `anthropic_beta_claude_tag_bundle_target` resource. In Anthropic's Terraform provider, which calls the Claude Tag API (beta, Claude Enterprise organizations only) to configure Claude in Slack, this resource attaches a Claude Tag Bundle. Destroying it detaches the Bundle. To keep the attachment, the developer replaces the resource with its own `removed` block:

```hcl
removed {
  from = anthropic_beta_claude_tag_bundle_target.dispatch

  lifecycle {
    destroy = false
  }
}
```

Each Bundle target resource of the channel needs one such block, alongside the `removed` block for the channel resource. Running `terraform apply` then ends Terraform's management with the Bundles still attached.